A value of `"50000"` in a USD spend limit row means 50000 cents, or $500, and `"12050.5"` means 12050.5 cents, fractional cent included. Both arrive as quoted JSON strings and not as numbers. They come from an example row with `"currency": "USD"` and `"period": "daily"` in the Claude API's beta List Effective Spend Limits response (`GET /v1/organizations/spend_limits/effective`, Claude Enterprise organizations only). The first is the effective limit in `amount`. The second is `period_to_date_spend`, which may carry up to three decimal places and reads `"0"` when the spend reading is temporarily unavailable.